**Q: A colleague told me that with the Vapi MCP connector, Claude can try out my voice agent before launch rather than me finding problems on live calls. Is she right?**

She is. Vapi MCP, the connector in the Claude marketplace that lets Claude work in your Vapi account, includes a capability that its listing titles "Test before going live." The testing is done with simulations and has three parts: Claude creates the simulations, runs them against your agent and reviews the results. Vapi agents make and answer phone calls, and this gives you a way to check one ahead of launch. As with the rest of the connector, you describe to Claude what you want.